An organization has settings for exporting Office agents monitoring through OpenTelemetry. An update to those export settings is listed by `GET /v1/compliance/activities` in the Claude Compliance API under the type `org_office_agents_otlp_settings_updated`. One of its optional fields is `new_otlp_protocol` (string or null). The record can show that the export endpoint was set, changed or cleared, but it always leaves out the endpoint's actual value.